Homeowners using a renovation-estimate agent liked watching it work: "Measuring the floor plan", then "Pricing tiles". After the upgrade from Claude Opus 5 to Claude Fable 5.2 the panel stays empty until the final quote appears, although the tools still run.

The narration has moved to another block type. Claude Opus 5 returns what it writes between tool calls as `text` blocks. Claude Fable 5.2 returns it as progress-update `thinking` blocks, with at most one ahead of each tool call. A panel that watches only for `text` misses them.

Restoring it takes a request change and a rendering change. Set `thinking.display` to `"updates"` (in beta) for the progress updates with reasoning hidden, or to `"summarized"` to receive both. Then have the panel draw the `thinking` blocks that sit between `tool_use` blocks, skipping any that are empty.